Gustavo, a research computing admin at a university, prefers Python and wants a script to print each lab's remaining budget above the message box. His first draft's `#!` line names an interpreter in a folder that students can write to.

The status line program in Claude Desktop on third-party (3P), version 4.4212.0 or later, must be an executable file on macOS and Linux, such as a compiled program or a script that starts with `#!`. On Windows it is an `.exe` file or a `.ps1`, `.cmd`, or `.bat` script. Claude Desktop doesn't check the interpreter that a `#!` line names, so Gustavo needs one installed where users can't change it. Python also runs code from the user's folders unless it starts with `-I`, so his first line becomes:

```python
#!/usr/bin/python3 -I
```